**Q: Once the research is finished I still lose days writing it up for the committee. Can Claude produce the memo, and does that mean it's making the recommendation?**

Claude for Financial Services can help with the write-up. Investment memo creation is one of its common use cases: it creates comprehensive investment materials with data-driven insights and professional formatting. On your second question, the answer is no. Claude for Financial Services is built for research and analysis, not investment advice, and that holds for memo work too. If you want Claude to query financial data providers through the product's Model Context Protocol (MCP) connectors, you also need valid licenses for those providers.